**Can someone show a minimal Python call to Claude Haiku 5.5 with no thinking?**

Pass `thinking={"type": "disabled"}` to `client.messages.create` in the Anthropic Python SDK. Claude Haiku 5.5 accepts `"disabled"` at `high` effort or lower, and it then answers without reasoning at any point in the turn.

```python
client = anthropic.Anthropic()

prompt = (
    "Label this review as positive or negative. Reply with "
    "the label only: The package arrived broken."
)

response = client.messages.create(
    model="claude-haiku-5-5",
    max_tokens=1024,
    thinking={"type": "disabled"},
    messages=[{"role": "user", "content": prompt}],
)

for block in response.content:
    if block.type == "text":
        print(block.text)
```

The Messages API returns `response.content` as a series of blocks. The loop checks each block's `type` and prints `block.text` for the text blocks. Leave the `thinking` object with only its `type` field, because it accepts nothing else with this value.